The skill frontmatter keys `display-name`, `default-enabled`, `fallback` and `metadata.*` became flexible about casing in Claude Code 2.1.186 (June 22, 2026), accepting kebab-case, snake_case and camelCase. Frontmatter here means the YAML block in a skill's `SKILL.md` file. The same version changed what happens when that YAML is malformed: the skill body loads with empty metadata instead of failing silently.